What developers pick when they are free to choose is one important measure of a tool's impact, Chris Rohlfs said when Anthropic asked about Claude Code adoption among his company's engineers. He followed that with a concrete outcome: results from a survey of the engineering team led the leadership of MagicSchool, the K-12 AI platform where he is a Staff Data Scientist, to upgrade the company to an Anthropic enterprise account.